An escape-room hint generator runs as a private install at each venue. Its developer is adding extra fields to every request to say which venue should be charged, even though each install already holds that venue's credential.

Those fields are unnecessary. Under Linked billing on Claude Platform, a customer's OAuth access token sent to `/v1/messages` or `/v1/chat/completions` bills that customer by itself. Neither `billing_policy` nor the `anthropic-user-profile-id` header is required there. The developer can also use the venue's token to count a prompt's tokens on `/v1/messages/count_tokens` and to call the Models endpoints. That is the complete list; the token works on no other endpoint, and other requests go out as your operator service account. Claude Platform OAuth, the source of these tokens, is a Beta Service whose endpoints and behavior can change.